An engineering lead at a travel booking company wants her customer chat feature moved to a newer Claude model. The current build runs on Claude Sonnet 5.5 and skips the step in which the model reasons before replying. She asks whether the upgrade is only a matter of swapping the model name.

For her app it is more than that. Anthropic announced in its changelog on December 21, 2026 that thinking, the reasoning Claude does before it answers, is always on in Claude Sonnet 5.6 and can't be turned off. Anthropic calls this a breaking change from Claude Sonnet 5.5. The API model ID for the newer model is `claude-sonnet-5-6`, and Anthropic says to update any requests that skip up-front thinking before switching to it. For requests that set `thinking.type` to `between_tools`, the update is to set `thinking.type` to `adaptive`.